# Worked example: migrating a mixed codebase to Claude Sonnet 5.6

A team has a Messages API service written for Claude Sonnet 3.7, an agent built on Claude Managed Agents, and deployments on Amazon Bedrock and Microsoft Foundry.

**Scoping.** The Claude Sonnet 5.6 migration guide addresses Messages API code, so the team applies it to the service. The agent gets a separate ticket, since Claude Managed Agents has its own steps for moving an agent to a new model.

**Choosing a path.** Claude Sonnet 3.7 predates Claude Sonnet 4, and the Claude Sonnet 4 steps also cover earlier Sonnet models. The team follows those.

**Getting Claude's help.** The `/claude-api` command first produces a list of breakages with no edits:

```text
/claude-api list what breaks moving to claude-sonnet-5-6. Don’t edit code.
```

After reading the list, the team has Claude migrate the project:

```text
/claude-api migrate this project to claude-sonnet-5-6
```

**Amazon Bedrock.** The service calls the `bedrock-mantle` endpoint. The team checks that endpoint's supported models, planning to call `bedrock-runtime` if Claude Sonnet 5.6 isn't listed, and verifies support for token counting before any endpoint change. The ID `global.anthropic.claude-sonnet-5-6` begins with `global`, which permits AWS to route requests worldwide. Staying in one geography would require that geography's prefix, and Claude Sonnet 5.6 might not take every prefix, so that check comes before switching.

**Microsoft Foundry.** The team deploys through **Custom settings** and picks a hosting option, which determines where prompts get processed. Before accepting the default, **Hosted on Azure**, they confirm two things: that their Azure subscription has access to it, and that it supports their features, because it leaves some out.